"It no longer asks permission, but it still hands me a to-do list and quits," says a developer whose Claude Fable 5.2 agent ports a restaurant ordering app to a new framework. She had added Anthropic's "Finishing work" text, a system prompt block that tells the model to persist while requested work is owed and to work through ordinary obstacles.

Her experience matches Anthropic's measurements. Anthropic replayed recorded sessions from an agentic coding product on Claude Fable 5.2 at `medium` effort with a version of that text. About half as many sessions ended with unfinished work that could have been continued. Most endings that asked permission or offered to continue disappeared, while endings that listed the remaining work and then stopped were not removed. Output tokens went up by about 30 percent, a cost she should include in her estimates.